**Should the pre-delete chat export be scoped to the project ID?**

*I've scripted plenty of Compliance API exports for Claude Enterprise. Before deleting a project in the new projects experience, I'd filter List chats by that project. Correct?*

No, filter by the owner only. Pass the project owner's ID in `user_ids[]` and send no `project_ids[]`:

```bash
curl --fail-with-body -sS -G \
  "https://api.anthropic.com/v1/compliance/apps/chats" \
  --data-urlencode "user_ids[]=$OWNER_USER_ID" \
  -H "x-api-key: $ANTHROPIC_COMPLIANCE_ACCESS_KEY" \
  -H "anthropic-version: 2026-10-21"
```

The chats that Delete project can affect may belong to any project, or to none, so a project filter could miss them. You also can't work out the list afterward from the delete response, because it doesn't name them. The call needs the `read:compliance_user_data` scope, and Get chat messages then fetches each chat's content.